Over lunch, the creator of a Claude-powered chess-lesson explainer jots down eight questions to test it with. Most concern a sharp gambit that he has been studying. He considers the test set finished.

Hand-written examples are a legitimate source of inputs for an eval, the collection of cases on which a Claude app is run and graded. When logs and complaint reports are unavailable, the `/claude-api build-eval` workflow asks the developer for five to ten examples off the top of their head. Such examples carry a known bias: they usually lean toward what is salient to the author and away from what is frequent in real use. A favorite gambit stands out in memory whether or not students ask about it often. The eight questions therefore serve as a seed, and the remaining cases have to be added before the set is complete.